**Q: One company we serve through Amazon Bedrock resells Claude to its own clients. Can I run it through the normal Enterprise Frontier Safeguards onboarding like everyone else?**

Not right away. Enterprise Frontier Safeguards (EFS) keeps retained prompts and responses in storage that the customer controls. A platform, meaning a company that serves Claude to its own customers ("end customers") through Bedrock, onboards each end customer who uses EFS separately.

Three cases count as other kinds of end customer: those who already have a user profile, those who buy API access from you, and those who serve Claude to their own customers. Yours is the third, so read Anthropic's separate guidance for these cases before the standard steps.

For any end customer, onboarding begins only after you've chosen or set up their S3 bucket and KMS key.